**Simplified stride calculation: a low-severity Zoom wrapper finding**

A simplified stride calculation is the one low-severity issue among four that a production quality review raised against the Zoom Video SDK's C++/CLI wrapper. The review appears in the Windows UI integration guide of the Zoom plugin, kept in Anthropic's knowledge-work-plugins repository, and locates the problem at two lines, 1162 and 1212. Its advice is to take the actual Y, U and V strides from the data object, using `data->GetYStride()` together with `GetUStride()` and `GetVStride()`.